An engineer working on a customer-support widget cares about how fast replies come back. He wants a setting for it on each request, and he wants his logs to carry a matching value from each response. His project uses the Anthropic C# SDK at version 12.57.0, where he finds neither.

Both pieces arrived one release later. Version 12.58.0 (2026-10-15) of the Anthropic C# SDK added the `speed` parameter and the `usage.speed` field to Messages, the API for sending a conversation to Claude and receiving its reply. The `speed` parameter goes on the request, and `usage.speed` is the `speed` field inside the `usage` object. Upgrading to 12.58.0 gives his code SDK support for setting the first and reading the second.